Window polling and cursor-driven incremental reads are the two supported ways to consume the Activity Feed in Anthropic's Compliance API. The first runs periodically and bounds each request with `created_at.gte` and `created_at.lt`. The second saves a cursor from one response and sends it with the following request. Both deliver identical `Activity` objects, so what separates them is the state that the client persists between calls.